**Q: Total beginner here. I've never sent a single request to Claude from code. Does the Claude Academy Vertex AI course start from zero?**

It starts with getting a request working. The first section of "Claude with Google Cloud's Vertex AI" on Claude Academy is called "Accessing Claude with the API", and its lessons come in this order:

- Accessing the API
- Vertex AI Setup
- Making a request
- Multi-turn conversations
- System prompts
- Temperature
- Response streaming
- Controlling model output
- Structured data

You cover access and Vertex AI setup before your first request, then move on to conversations with several turns and to shaping what Claude returns. A quiz on accessing Claude with the API ends the section.